**Minimal YAML for alert email on self-hosted Claude Managed Agents, please. Also, what controls the link inside the messages?**

Add this to the server's settings file, with your own values:

```yaml
mail:
  host: smtp.example.com
  from: cma-server@example.com
  recipients:
    - alerts@example.com
  username: mailer
console:
  url: https://cma.example.com
```

The link in the risk detection emails comes from `console.url`. Under `mail`, `host` is the SMTP server, `from` is the sender address, `recipients` lists who gets the alerts, and `username` is the SMTP sign-in name. The password doesn't go here; it is set as `CMA_MAIL__PASSWORD` in the server's environment.

Look for an existing `console` section before pasting. If there is one, put `url` inside it, because a file with two `console` sections keeps the server from starting.